The `_meta` object in the `params` of a Model Context Protocol (MCP) request, such as `prompts/get`, carries information about the protocol and the client. In version 2026-07-28, `io.modelcontextprotocol/protocolVersion` holds `"2026-07-28"`, `io.modelcontextprotocol/clientInfo` holds an object with `name` and `version`, and `io.modelcontextprotocol/clientCapabilities` holds the client's capabilities, which in this excerpt include elicitation.

```json
"_meta": {
  "io.modelcontextprotocol/protocolVersion": "2026-07-28",
  "io.modelcontextprotocol/clientInfo": {
    "name": "example-client",
    "version": "1.0.0"
  },
  "io.modelcontextprotocol/clientCapabilities": { "elicitation": {} }
}
```